**No recognizer or classifier to train**

Three separate components used to stand between raw text and a knowledge graph of entity nodes and relation edges: a domain-trained named-entity recognizer, a relation classifier, and heuristics for deciding which names refer to the same entity. Teams also had to keep them all working when their data changed. Writing a prompt to Claude for each stage removes that training work, and extraction then needs no labeled examples. Anthropic demonstrates this approach in the Claude Cookbook guide "Knowledge graph construction with Claude".